Essay feedback from a homework-help tool on the Claude API often rewrites the student's paragraph outright instead of giving hints. The developer plans to change "try to guide the student" into "really try to guide the student." Meanwhile, a whole section of the prompt still walks through producing a polished model answer.

Eval hill-climbing, the practice of changing an app and rerunning a fixed eval each round, targets a failure behavior at its root. There are two usual forms: rewrite the section that causes the behavior, or add the rule or capability that is missing. Here the model-answer section is the cause, so the round's patch rewrites it around hints. The reason is measurement. A round should go to a change whose effect clears the noise floor, the score movement that happens by chance, because anything smaller is kept or reverted mostly by luck.